**Outgoing and incoming demands in Claude for Legal**

Before a demand is drafted, `/litigation-legal:demand-intake` collects context on parties, facts, basis, leverage and privilege; this agent is Demand Intake. The draft itself comes from `/litigation-legal:demand-draft`, the Demand Letter Drafter, which works with awareness of Federal Rule of Evidence 408 (FRE 408) and includes a send gate. When the demand is inbound, `/litigation-legal:demand-received` covers options, a portfolio cross-check and a handoff under the name Demand Received Triage. Anthropic's Claude for Legal keeps all three in the `litigation-legal` plugin.